A site owner who wants to know whether Anthropic crawls web data, and how to block the crawler, has a Claude Help Center article to read. So does a person asking whether their Outputs can be used to train an AI model, or how Anthropic handles governmental requests for user information. Each of these articles is in the "Privacy and legal" collection.